**Which `crossSessionInbound` value does Claude Code pick first?**

*I'm new to this. My company deploys settings, I have my own user file, and a script launches Claude Code with `--settings`. They disagree about messages from other sessions. Who wins?*

For `crossSessionInbound`, the key that makes a session accept, hold, or refuse incoming messages, Claude Code checks managed settings first, the `--settings` flag second, and user settings third, then uses the first value it finds. Your company's value therefore beats the script's, and the script's beats yours.

If all three leave the key unset, Claude Code would normally decide message by message, but a `hold` or `refuse` in the project's settings replaces that default. A stricter value in `.claude/settings.local.json` also applies over managed settings and the flag.